**About to add a fresh AKS node pool for Claude Managed Agents sandboxes (self-hosted, `closed` egress). Anything DNS-related to pass at creation time?**

Yes, a config that disables LocalDNS. That's a DNS proxy on each node, and AKS might enable it without being asked. In the `closed` and `gateway` egress modes, a sandbox that can reach it doesn't start.

Save Microsoft's [LocalDNS configuration template](https://learn.microsoft.com/azure/aks/localdns-custom) as `localdns.json`, change the top-level `mode` to `Disabled`, and add `--localdns-config ./localdns.json` to your `az aks nodepool add` command.

Don't stop at this one pool. For those two modes, LocalDNS has to be off in every pool that can run sandboxes or the egress gateway.